**Q: Our Postgres has several nodes. Do I list all of them in the Claude apps gateway's connection string so it can fail over?**

You can't list them, because `store.postgres_url` in the Claude apps gateway's `gateway.yaml` takes one host. Give it the single address that sits in front of the nodes, such as your managed service's endpoint, a load balancer, or a virtual IP.

Also set a readiness grace period longer than a failover takes. By default, `/readyz` reports not-ready as soon as Postgres is unreachable, so every replica fails its readiness check at once. The setting is `store.readiness_grace_seconds`, for example `300`. It requires Claude Code v2.1.282 or later on the gateway server, and an earlier gateway refuses to start when it finds the key. With spend limits on and the default fail-open behavior, requests are unmetered during the outage, so keep the value as low as covers the failover.